Measurable improvements delivering high-quality results at even faster speeds were an expectation that Joel Hron voiced in an Anthropic announcement of July 10, 2024. He tied them to fine-tuning Claude 3 Haiku in Amazon Bedrock around industry expertise, adding, "We've already seen positive results with Claude 3 Haiku, and fine-tuning will enable us to tailor AI assistance more precisely." Hron spoke as Head of AI and Labs at Thomson Reuters, the global content and technology company whose customers are professionals in legal, tax, accounting, compliance, government and media.